**Automating recurring work in Claude Code**

Work that repeats, such as a review that should happen every day, doesn't need someone to start it by hand or an outside event to set it off. Claude Code can begin it on a timetable: you choose how often it should run, and the schedule acts as the trigger. The running can take place on the CLI, on Desktop, or in the cloud. For this kind of recurring automation, the Claude Code feature to use is scheduled tasks.